Marisol runs cloud infrastructure for a logistics firm that uses Claude on Google Cloud's Agent Platform. She wants to swap the encryption key used for US traffic, and she worries that she'll have to resend every other setting or lose it.

The Claude API beta endpoint Update Google-Managed Project Data Controls fits this job. It turns a data control on or off for a Google Cloud project, or changes the key or bucket set for a region. Controls and regions left out of the request stay as they are, so she sends only the `us` key:

```bash
curl https://api.anthropic.com/v1/organizations/providers/google/projects/123456789012/data_controls \
    -H 'Content-Type: application/json' \
    -H 'anthropic-version: 2026-10-21' \
    -H 'anthropic-beta: google-managed-data-controls-2026-09-01' \
    -H "Authorization: Bearer $ANTHROPIC_API_KEY" \
    -d '{"cmek": {"type": "enabled", "external_key_ids": {"us": "ekey_01SDCCSbTxrXDpWc1phhtcfK"}}}'
```

The method is `POST` and the path is `/v1/organizations/providers/google/projects/{project_number}/data_controls`. Her other regions' keys and her storage settings are untouched. Her organization must already have proved that it owns the project.